ai-visibility-competitor-gap is the skill in AI Visibility - Automations.app that compares named competitors. According to the plugin's listing in the Claude marketplace on claude.com, the comparison is made on the same prompt panel, meaning that one set of prompts is used for every competitor. The skill identifies evidenced gaps, and the listing specifies that it does so without inventing market share.